**Q: Here's an odd one. My orchestrator adds a handoff note as a system message immediately after the tool results, and Claude Opus 5.6 sometimes carries on as if the note weren't there. The request succeeds. What should I change?**

Change how the message begins. When a system message comes right after tool results, Claude Opus 5.6 might ignore text in it, such as a decision or a handoff note. This can happen even though the request returns no error.

The fix is to start the system message with a line that introduces what follows. For example, you could put a sentence saying that a handoff note from the previous agent comes next, and then include the note below it.